A consultancy is retiring the Slack workspace it used for a pilot with Claude, and the organization's Owner wants everything Claude recorded there removed from Anthropic's side. He has already switched Claude off for that workspace, but that setting deletes nothing.

To delete all of a workspace's Claude Tag data, he disconnects the workspace:

1. Go to `claude.ai/admin-settings/claude-tag`.
2. Under **Claude's access**, open the **Channels** tab and select the **Slack** row, which opens the **Slack** page.
3. Under **Connected workspaces**, disconnect the workspace or the Enterprise Grid.

Uninstalling the app from the workspace in Slack is the other route, but on Enterprise Grid an uninstall doesn't always delete the data. Pairing the same workspace to the same organization again within a few minutes of disconnecting can cancel the deletion. What Claude posted in Slack stays there under the workspace's own retention settings.